**After we agree on an outline, what does the doc-coauthoring skill have Claude actually create, and where?**

A scaffold: an initial document holding all the section headers with brief placeholder text such as "[To be written]" or "[Content here]". Anthropic's doc-coauthoring skill, from the anthropics/skills repository, gives two routes that depend on Claude's environment.

With access to artifacts, Claude uses `create_file` to create an artifact and provides the link to it, so that both you and Claude have a scaffold to work from.

With no access to artifacts, Claude creates a markdown file in the working directory, names it appropriately (the skill's examples are `decision-doc.md` and `technical-spec.md`) and confirms the filename.

Either way, Claude then indicates that it is time to fill in each section.